**An error where the chart should be**

A financial analyst asks Claude for quarterly figures through a company connector and gets an error in the conversation. The connector's vendor had shown an interactive chart. Raj, who administers Claude Desktop on 3P, takes the ticket.

The chart is an MCP App, an interactive widget that some connectors return and that Claude Desktop renders in place of a plain-text tool result. Each widget loads in a sandboxed iframe on `*.claudemcpcontent.com`.

Raj checks two things. First, `disableNonessentialServices` has to be unset or `false`. Setting it to `true` blocks `*.claudemcpcontent.com`, and the conversation then shows an error in place of the widget. Second, the perimeter firewall has to allow the widget hosts listed in the firewall rules for Claude Desktop on 3P. Both conditions are needed to show widgets.